QualityManagement is a group of four Zoom classic OAuth scopes in `classic-scopes.md`, a reference file of the Zoom plugin in Anthropic's knowledge-work-plugins repository. Two of them, `qm_evaluations:read` and `qm_evaluations:read:admin`, carry the description "Read evaluations". The other two, `qm_interactions:read` and `qm_interactions:read:admin`, carry the description "View interactions". The file lists no associated APIs for any of these four scopes.